A portfolio analyst supports a household with dozens of positions, one of them an obscure fund, and wants to know how those holdings get matched on the risk platform. The portfolio-rebalance-review skill in Anthropic's Claude for Financial Advisors plugin calls this re-keying. It tells Claude to resolve every position through the analytics platform's security search, sending the whole set in one batched call rather than one call per ticker. A `unique` result proceeds by its CUSIP identifier. An `ambiguous` or `none` result is never guessed and never silently dropped. Two options are offered: a proxy security that the advisor names, or explicit exclusion, with the portfolio total visibly adjusted down by that position's value. The adjusted total goes into the Data Note so that no later figure is read against the wrong base.